Hooks in the Claude Agent SDK are what Greptile, an AI code review company, uses to inject determinism, meaning guaranteed and repeatable behavior, at the points where it matters. In Greptile's reviews, the hooks ensure that every file in a pull request gets examined. Anthropic's case study calls this guarantee essential for enterprise customers who need thorough, consistent coverage.